**Self-test: fill in the `secret_store` settings**

Answer each prompt about a self-hosted Claude Managed Agents server before you read the line below it.

**1. The settings file has no `secret_store` block. Where are vault credential secrets kept?**
In the server's database. A block moves new ones to AWS Secrets Manager, Google Cloud Secret Manager, Azure Key Vault, or HashiCorp Vault.

**2. Write the AWS block for `us-east-1`.**
`secret_store: {type: aws_secrets_manager, region: us-east-1, prefix: cma-server/prod/}`

**3. A colleague hands you a Google Cloud project's ID, `my-project`, and its number. Which goes in the block?**
The ID: `secret_store: {type: gcp_secret_manager, project: my-project, prefix: cma-server-prod--}`

**4. How does the server authenticate to those two clouds?**
In the way that it already authenticates for inference.

**5. Besides `address` and `prefix`, what does `type: hashicorp_vault` need?**
Exactly one login method. `approle` pairs a `role_id` with a secret ID read from `secret_id_file`, `kubernetes` uses the server pod's service account token, and `token_file` reads a token that Vault Agent writes.

**6. Can a server installed with the server Helm chart use `kubernetes`?**
No, because the chart's server pods receive no service account token. The method suits only your own Kubernetes install, where the pod has one. Bind the Vault Kubernetes role there to the server's namespace and service account, and not to `cma`, the sandboxes' namespace.

**7. With the chart, a Secret in the server's namespace holds the AppRole secret ID under the key `secret-id`. What two values do you set?**
Name the Secret in the chart's `server.extensionFiles.secretName`. Then set `approle.secret_id_file` to `/run/cma-server/extension-files/secret-id`, since the chart mounts each key as a file in that directory.